**Getting a filtered list of chat metadata**

Targeted compliance review calls for a narrowed list of chats instead of every chat at once. The Claude API provides that list as chat metadata, which a caller can filter by creator, organization, project and time. The compliance endpoint that does this is named List chats, and it is called with a GET request to `/v1/compliance/apps/chats`. All of its filters are optional query parameters.